**Q: In Claude Code's screen reader mode, the display freezes briefly right after I approve a plan. Is that a bug, and can I make the pause longer?**

That pause is intended, and its length is adjustable. In screen reader mode, which renders flat text without decorative borders or animations, the screen stops updating for a set time after you approve a plan. The environment variable `CLAUDE_AX_ANNOUNCEMENT_HOLD_MS` sets that time in milliseconds. The default is `1000`, and Claude Code caps the hold at `10000`.

```bash
export CLAUDE_AX_ANNOUNCEMENT_HOLD_MS=3000
claude
```

This example holds the screen for three seconds. The variable is ignored in project and local settings, and it requires Claude Code v2.1.288 or later.